**How do I fetch one specific version of a skill through the Claude API?**

Use the Get Skill Version endpoint. It is a `GET` request to `/v1/skills/{skill_id}/versions/{version}`, and both placeholders are path parameters. Put the skill's unique identifier in `skill_id`, and put the version you want in `version`. That second value is either a version ID or the literal `latest`, unless your request carries the `skills-2025-10-02` beta header, in which case versions are addressed by Unix epoch timestamp. A successful call returns a `SkillVersion` object describing that single version.

```bash
curl https://api.anthropic.com/v1/skills/$SKILL_ID/versions/$VERSION \
    -H 'anthropic-version: 2026-10-21' \
    -H "Authorization: Bearer $ANTHROPIC_API_KEY"
```